Anthropic's enterprise customers and its partners are the first organizations served by the company's nomination-only training in deep, hands-on Claude skills. That initial audience is a starting point, since Anthropic says the training will expand over time to cover more roles. The program with this starting scope and planned growth is Claude Frontier Academy.